**Q: Beginner question, sorry! When I mention files with `@` in Claude Code, do I have to type the whole path from the root, and send one message per file?**

Neither. Paths after `@` in Claude Code may be relative or absolute, so a short form like `@src/utils/auth.js` works. You also don't need to type every character: entering `@` brings up a suggestion menu, and pressing Tab completes the path.

Several files can go into the same message, written as in "@file1.js and @file2.js". That lets you ask one question that involves both files instead of splitting it across turns.